An estimator who is offered a realistic alternative date has a commercial conversation they can actually hold with the customer. A quote that silently promises an impossible date, by contrast, is the failure that a delivery-date check exists to prevent. For that reason, the `quote-build` skill of Anthropic's Claude for Manufacturing plugin instructs Claude to state plainly when the requested date cannot be met and to supply the earliest date that can be.